**A Converse integration that needs to search tools**

An integration that calls Claude through the Converse API on Amazon Bedrock's `bedrock-runtime` endpoint cannot use one server-side tool that Bedrock otherwise offers. To get it, the calls have to go through the InvokeModel API. The tool is tool search, which is GA (generally available) on Bedrock as well as on the Claude API, Claude Platform on AWS, Vertex AI and Microsoft Foundry.